A Compliance API record of a change by Anthropic that saved a 24-hour value for a Claude for Government tenant can be traced to release 2026.11.24.1. That release cut a default to 12 hours but left existing tenants that were on the old default at 24 hours. Such a tenant moves off 24 hours when an administrator edits the value or selects **Reset to default**, which yields 12 hours. The setting involved is **Session idle timeout**.